`zoomAccessToken` is a parameter of `zoom.startMeeting` in `@zoom/meetingsdk-react-native`, the React Native wrapper for the Zoom Meeting SDK. In the start-meeting example of the Zoom partner-built plugin (part of Anthropic's knowledge-work-plugins GitHub repository), it is filled with a token called a ZAK. The example's notes state that the wrapper's validation requires `zoomAccessToken` for a host start.

```tsx
await zoom.startMeeting({
  userName: 'host-name',
  meetingNumber: '123456789',
  zoomAccessToken: '<ZAK>',
});
```

Here `zoom` is the instance returned by the package's `useZoom()` hook, and `'<ZAK>'` is a placeholder for the actual token.